Adding `None` or `Other` to a list of choices is unnecessary when the user can already skip the question or type an answer of their own. Both abilities are always present in AskUserQuestion, the question tool used during plugin customization: it shows a Skip button and a free-text box for custom replies. That is why the cowork-plugin-customizer skill in Anthropic's knowledge-work-plugins repository instructs Claude to leave those two options out.